**Q: I lead a help desk and I'm cautious about new integrations. My understanding is that the LogMeIn Resolve connector for Claude can't do more than the technician using it is already allowed to do. Have I got that right?**

Yes. The connector acts on behalf of the signed-in technician and stays within that user's existing permissions in LogMeIn Resolve, the device management and monitoring platform it connects to. The listing in the Claude marketplace also separates reading from changing. It says: "Read actions never change data; creates, updates, and session actions are yours to approve." By that description, looking up a device or a ticket leaves the data as it was, while opening a new ticket or starting a remote support session is an action for the user to approve.